**I figured I could just POST a session to Claude Managed Agents and have the agent spring into existence with it. Can I skip the separate agent call?**

No. Under the `managed-agents-2026-04-01` beta, a session needs an agent that already exists, so the order is fixed:

1. Call `POST /v1/agents` to create the agent. The response gives you an `id` such as `agent_abc123`.
2. Call `POST /v1/sessions` and reference that ID in the `agent` field.

The raw HTTP body for the second call can look like this:

```json
{
  "agent": { "type": "agent", "id": "agent_abc123", "version": 1 },
  "environment_id": "env_abc123",
  "async_tools": { "type": "enabled" }
}
```

Even the `agent_with_overrides` form of `agent`, which changes the model, system prompt or tools for one session, does not remove this step. Create the agent first every time you set up a new one.